A copywriter wants to find a French competitor in an ad library, but she can't remember where the accents go and only recalls part of the company's name.

QuickDesign's MCP tool `quickdesign_spy_search_brands` suits that search. It looks through the Spy Brands library, QuickDesign's collection of competitor ads, by brand name. The quickdesign skill's MCP reference describes it as diacritic-insensitive, so accent marks don't decide the match, and prefix/suffix-tolerant. Its listed cost is 0. In the reference's table of MCP tools, it is the only entry without a "(Phase 2)" label; the other nine tools all carry that tag. To use it on the web, she first adds `https://app.quickdesign.io/api/mcp` as a custom connector in claude.ai, approves the OAuth consent screen and starts a new chat.